When a response announces a tool call but includes none, Claude Code asks Claude to supply the call. It makes that request at most twice, up from a single retry in versions before v2.1.307. If the two retries also come back without the call, the turn ends and the user has to send a new message to try again. The error shown in that case is `The model's tool call could not be parsed (retry also failed).`